**Q: Which paging stats does the Claude Tag handoff report give?**

The "Alerts and pages" part of the `oncall-handoff` template, in Anthropic's claude-tag-oncall plugin, opens with three kinds of numbers. First come the counts of pages, high-urgency pages and distinct monitors, with the page and monitor totals compared against the previous window. Next is a split between business hours and off-hours, where off-hours means nights and weekends, judged by the team's workday in channel-local time. Last is intake: how many of the alerts got any human response, meaning an ack, a reply or an action. The template describes the remainder as having "fired into silence."